**Which tools in the Steadybit connector for Claude deal with experiments and templates?**

Seven of the Steadybit connector's tools concern chaos experiments and the templates used to create them. Five have "experiment" in the name:

- `create_experiment`
- `create_experiment_from_template`
- `draft_experiment`
- `get_experiment`
- `run_experiment`

The other two concern templates: `get_template` and `list_templates`. These names line up with the capabilities described for the connector, which include reading existing experiment designs, drafting new ones from a plain-language description, creating experiments from your own templates, and starting runs.